No answer has come yet for a developer at a textile mill who asked whether Claude Opus 5.6 can run without retention. Her defect-report tool reaches Claude through Amazon Bedrock, and the launch date is close.

An organization that uses Claude through a cloud provider asks its account team whether the model is available there with zero data retention. Unless Anthropic has confirmed eligibility, the organization should use Claude Opus 5.6 with 30-day retention, the requirement that applies to Covered Models wherever they are offered. On Amazon Bedrock there is a second source of confirmation, because AWS can also confirm eligibility.

Until one of them confirms, she runs the model with 30-day retention. On Amazon Bedrock and Google Cloud's Agent Platform, retained data stays within the cloud provider's environment, and each platform's documentation gives the enablement steps.